**Four places where the SDK leaves local paths visible**

Local paths aren't hidden in four kinds of text that a browser driver produces: error text from a member (browser action), the line that an action such as `left_click` returns, the error of a failed download, and the message of a dismissed dialog. The checks you configure need the same care, since refusal text from a URL policy, file policy or `confirm` callable goes to Claude unchanged. With the browser toolset (beta, Python and TypeScript SDKs), catch exceptions inside members and replace them with a path-free `ToolError`, which TypeScript code throws.